The finance lead at a small game studio sees that two runs of the same coding request produced very different amounts of output, although nobody switched models. He asks an engineer how that can happen. In Claude Code, the model setting decides two things, according to Lydia Hallie's July 7, 2026 article on claude.com. It chooses which set of frozen weights (the numbers fixed during training) handles the request, and so the overall capability range. It also decides what each output token, one small piece of generated text, costs. It does not decide how many tokens get generated. That number can vary a lot for the same prompt, depending on how much work Claude decides to do, and the amount of work is what the effort level controls.